Once code is pushed to the `agent-runtime` branch of Anthropic's re:Invent 2025 coding agent demo, two deployment jobs follow. Running AWS CDK synth, test and deploy, recording `deploy-state` in SSM and starting the frontend build is the work of `deploy-infrastructure.yml`. Building the app the agent generated, publishing it on S3/CloudFront and adding its URL to the issue is the work of the other GitHub Actions workflow in riv2025-long-horizon-coding-agent-demo, `deploy-preview.yml`.